Two read-only tools supply Claude with public Franklin Templeton fund information, links to fund documents and published investment insights. One is called `get_ft_query_funds` and the other `get_ft_search_insights`. These are the tools listed for Franklin Templeton Funds and Insights, a connector that appears among the plugins in the Claude marketplace.